**External session storage in the Claude Agent SDK for Python**

Version 0.1.64 of the Claude Agent SDK for Python added full `SessionStore` support, at parity with the TypeScript SDK. A session store is a pluggable place to keep session transcripts, and an adapter is a class that connects the SDK to one particular storage backend.

*The protocol.* As introduced in 0.1.64, `SessionStore` had five methods: `append`, `load`, `list_sessions`, `delete` and `list_subkeys`. The release included `InMemorySessionStore` as a reference implementation of that protocol. Transcripts were mirrored via `--session-mirror`, and a session could be resumed from a store.

*The helpers.* Nine async, store-backed helper functions arrived in the same release. Three of them are `list_sessions_from_store`, `get_session_messages_from_store` and `fork_session_via_store`.

*The reference adapters.* Three example adapters were added under `examples/session_stores/`, each with its own storage layout:

- S3 stored JSONL part files, mirroring the TypeScript S3 reference.
- Redis used RPUSH/LRANGE lists together with a zset index.
- Postgres used `asyncpg` and jsonb rows.

These adapters were not shipped in the wheel. Installing the package did not provide them, and a developer who wanted one had to copy the file into their own project.

*The test harness.* For authors of third-party adapters, 0.1.64 supplied a conformance harness at `claude_agent_sdk.testing.run_session_store_conformance`. It checked an adapter against 13 contracts. A developer whose backend was not S3, Redis or Postgres would implement the protocol's methods and then run that harness against the result.